"0.9 on four samples, so let's run all three hundred," says the developer of a Claude tool that tags app-store reviews. He has looked only at the score his new eval runner printed.

The claude-api skill asks for one more check. A new runner gets a pilot run, on the full set if that is cheap or on a handful of inputs otherwise, and the result row it wrote must be read before anything is computed. On that row, `model`, `usage`, the trace file and whichever guardrail fields were chosen should all be present and non-trivial.

The printed number reveals none of this. A field that is missing or zero in the pilot will be missing or zero on all three hundred cases, and after the full run it usually can't be reconstructed. The runner gets fixed until one row is complete.